**Q: What fields are inside `default`, `slack_default`, or a reply mode option like `mention_only`?**

A: The schema lists none. In the Anthropic Terraform provider's `anthropic_beta_claude_tag_slack_channels` data source, `default` and `slack_default` are two of the settings levels a value can come from, and under both `items.sources.enabled` and `items.sources.environment_id` they have no nested attributes listed. The same holds for all four options under `items.settings.reply_mode`, the setting for how Claude takes part in a channel: `always_awake`, `automatic`, `mention_only` and `thread`. Other levels do carry fields; `slack_channel`, for example, has `slack_channel_id`.